A custom status line under the Claude Code prompt can be tuned in three ways. Re-running the command on a timer uses `refreshInterval`, a count of seconds that cannot go below `1`. Adding spacing uses `padding`, counted in characters. Removing the built-in vim mode indicator, when your script prints `vim.mode` on its own, uses the Boolean `hideVimModeIndicator`. All three are optional members of the `statusLine` object, alongside `"type": "command"` and the `command` string. The version below re-runs every 5 seconds and calls `jq`, which must be installed, in a shell:

```json
{
  "statusLine": {
    "type": "command",
    "command": "jq -r '\"[\\(.model.display_name)] \\(.context_window.used_percentage // 0)% context\"'",
    "refreshInterval": 5
  }
}
```